**HIPAA status of `eager_input_streaming`?**

Eligible. That field turns on fine-grained tool streaming for a user-defined tool, and fine-grained tool streaming on Claude Platform is eligible for HIPAA readiness. The applicable endpoint is `/v1/messages`, the Messages API.

With the feature on, a tool's input goes to your client as Claude generates it, with no buffering or JSON validation on the server, which shortens the wait for the first fragment of a large parameter such as a document or a block of code. Zero data retention is a separate item with its own status: the feature is eligible there too, though restrictions apply to Covered Models.